An invoice-processing pipeline needs Claude to call one particular extraction tool on every document. When the developer required that call while also giving Claude Sonnet 4.6 a fixed reasoning allowance, the Claude API returned an error, so he split the job into a reasoning request and a separate extraction request.

Requiring a tool call is forced tool use, and the fixed allowance is extended thinking (`thinking.type` of `"enabled"` with `budget_tokens`). That combination returns an error. Under adaptive thinking, where `thinking.type` is `"adaptive"` and `output_config.effort` sets the depth, the behavior of forced tool use depends on the model.

Migrating therefore replaces a blanket error with a per-model answer, and it carries no promise that the combination works everywhere. Before merging the two requests, he should confirm how forced tool use behaves with adaptive thinking on the exact model he calls, and check again if the migration also changes models.